A code reviewer at an optometry software company approves every new Claude option with the same note: "Same URL as before, so same coverage." The company's organization has HIPAA readiness, and the note is wrong.

Standard calls to the Claude Messages API (`/v1/messages`) that generate responses do qualify for HIPAA readiness and for both forms of zero data retention (ZDR): Legacy ZDR and Enterprise Frontier Safeguards (EFS) ZDR, which is in beta. Eligibility, however, is decided feature by feature, and features on that endpoint differ:

- `code_execution` (code execution tool): neither ZDR nor HIPAA eligible.
- `thread` (message threads): neither ZDR nor HIPAA eligible.
- `context_management` (context editing): ZDR eligible, not HIPAA eligible.

The reviewer should check the tools and fields in the request body against the feature eligibility table, and keep protected health information out of requests that use any of these three.